**OAuth step-up and MCP Inspector load runs**

OAuth step-up, the prompt to grant scopes that the current session lacks, does not happen during an MCP Inspector load run. If the tool being loaded needs such scopes, every call fails and the challenge appears in the summary's `errorMessages`. The fix is to make one plain `tools/call` of that tool first, which grants the scopes, and then start the load test.

```bash
mcp-inspector --cli <server> --method tools/call --tool-name search \
  --tool-arg query=mcp
```